**I assumed Michael Moore's "Seven security projects for defenders to start now" would be full of brand-new techniques for the AI era. Is it?**

It isn't, and Moore, Anthropic's Cybersecurity Lead, says so directly in the December 2026 article: none of the seven projects are new ideas. What has changed, he writes, is how much time defenders have when something goes wrong. He acknowledges that the projects take time and budget, and that many need buy-in from teams beyond security. The encouraging part is that, in Anthropic's experience, AI can now take on much of the work that used to stall projects like these.